A tabletop-campaign assistant gives each gaming group its own Claude Managed Agents memory store and runs in several environments. To keep its own database in step, the backend loops over those resources on a timer, and most passes find nothing new.

Webhooks, in which the platform notifies the backend when an event occurs, suit this better. On July 22, 2026, webhooks for Claude Managed Agents were extended to the environment and memory store lifecycle with seven event types in two families:

- four `environment.*` event types, for environment lifecycle changes
- three `memory_store.*` event types, for memory store lifecycle changes

With these, the backend reacts to lifecycle changes without polling. The developer removes the timer and has the webhook handler check whether an event's type begins with `environment.` or `memory_store.` before updating the matching record.